**So if I run a bunch of tasks in the browser with Claude Code on the web, that counts against the same limits as my other Claude Code use, right?**

Right, according to Anthropic's October 20, 2025 announcement of Claude Code on the web, the feature later renamed cloud sessions. It stated: "Cloud-based sessions share rate limits with all other Claude Code usage." Under that rule, tasks delegated from the browser and run on Anthropic-managed cloud infrastructure count toward the same rate limits as the rest of your Claude Code work.